**How do I register a self-hosted Managed Agents deployment as trusted in Keycloak?**

*I expected to point Keycloak at a JWKS endpoint and let it fetch keys. Is that how the identity provider is configured?*

No, the keys are pasted in. To let Keycloak accept workload authorization grants signed by a self-hosted Claude Managed Agents deployment, add the deployment to the realm as an identity provider of type **JWT Authorization Grant**, and give it the deployment's issuer URL. Turn off **Use JWKS URL**, then paste the deployment's key set into **Validating public key**.

When the deployment gets a new key set, replace it at once in this provider and in the deployment's client. Then click **Save** on that client's **Settings** tab, or a removed key can keep working.